**Q: I'm new to this. I have a Claude Code OAuth token but no Anthropic API key. A teammate says the token is enough to run the Claude Code Base Action. Is that true?**

Your teammate is right. The Claude Code Base Action (`anthropics/claude-code-base-action@beta`), a GitHub Action for running Claude Code in workflows, accepts an `anthropic_api_key` input for direct Anthropic API authentication. It also accepts `claude_code_oauth_token`, a Claude Code OAuth token, as an alternative to the API key. Both inputs are optional and default to an empty string. This step reads the token from a GitHub secret:

```yaml
- name: Run Claude Code with OAuth token
  uses: anthropics/claude-code-base-action@beta
  with:
    prompt: "Update dependencies"
    claude_args: '--allowedTools "Bash(git:*),Read,Glob,Grep"'
    claude_code_oauth_token: ${{ secrets.CLAUDE_CODE_OAUTH_TOKEN }}
```